A Zoom Meeting SDK app on Windows learns that a local recording has started, stopped, paused, is connecting, or has halted on a full disk through the values `Recording_Start`, `Recording_Stop`, `Recording_Pause`, `Recording_Connecting` and `Recording_DiskFull` of `RecordingStatus`. Changes to a cloud recording arrive separately, in `onCloudRecordingStatus`. According to the partner-built Zoom plugin's local recording guide, the local updates are delivered to the `IMeetingRecordingCtrlEvent` callback `onRecordingStatus`.

```cpp
// Local recording status changes
virtual void onRecordingStatus(ZOOMSDK::RecordingStatus status) override;

// Cloud recording status changes
virtual void onCloudRecordingStatus(ZOOMSDK::RecordingStatus status) override;
```